**AppFollow AI Toolkit: Questions and Answers for a New User**

*What does the Verified label on the plugin mean?*
The AppFollow AI Toolkit has the Verified developer tier in the Claude marketplace. That tier marks plugins from developers whose identity Anthropic has verified.

*Under which marketplace categories is it listed?*
It appears under Product, APIs and Websites.

*What does the plugin connect to?*
It includes a connection called Appfollow, which connects to `mcp.appfollow.io`.

*How many skills come with it?*
There are six: `search`, `feedback-analysis`, `keyword-tracking`, `competitors`, `aso-audit` and `using-appfollow`.

*How does an app come to be tracked in AppFollow?*
The `search` skill and the `/search` command handle this. Working via the AppFollow MCP, they find the app on the App Store or Google Play and start tracking it. They also pass structured app references on to two report skills, `feedback-analysis` and `keyword-tracking`.

*What happened to the `/aso-analysis` command?*
It was renamed to `/keyword-tracking`. The old name remains as an alias, and that alias will be removed in a later release.

*Is `/aso-analysis` another name for the `aso-audit` skill?*
No. The two names look alike, but the `/aso-analysis` alias leads to `/keyword-tracking`, and `aso-audit` and `keyword-tracking` are separate skills in the plugin.